Darnell, a records clerk at a small law office, has to join two PDFs, break a third into pieces and turn a sideways page, all from a terminal. The `pdf` skill in the research-agent demo of the anthropics/claude-agent-sdk-demos repository lists pdftk among its command-line tools, with the condition "if available", so these commands apply only where pdftk is present on the machine.

```bash
# Merge
pdftk file1.pdf file2.pdf cat output merged.pdf

# Split
pdftk input.pdf burst

# Rotate
pdftk input.pdf rotate 1east output rotated.pdf
```

The first command, built on `cat`, combines `file1.pdf` and `file2.pdf` into `merged.pdf`. The `burst` operation splits `input.pdf`. The third command rotates a page with `rotate 1east` and saves the result as `rotated.pdf`. Each of Darnell's three chores takes one line, with no Python script.